The **Dismiss session** action belongs to the `admin` role in risk detection, the self-hosted Claude Managed Agents feature that flags risky agent sessions. People with the `developer` or `user` role can't use it. Dismissing takes the flag off the session for every person in the workspace, and there is no way to undo it. The session can still be flagged again if a later review does so.